A freelance developer named Tomás is connecting a tutoring company's booking page to Zoom. He has received a long string from Zoom, tried to decode it to see what is inside, and got nothing readable. He also wants to know where to put it and how long it works.

The oauth skill of the partner-built Zoom plugin, in Anthropic's knowledge-work-plugins repository, identifies this kind of credential as an access token, whose purpose is to authenticate API requests. According to the skill, it is an opaque string and not a JWT (JSON Web Token), which explains why decoding it as one fails. It lasts 1 hour in all OAuth flows. Tomás sends it with his API requests in this header, replacing the placeholder with the token:

```
Authorization: Bearer {access_token}
```